**My agency's IT team says they installed Claude in Office for me through Claude for Government. I'm new to add-ins. Where do I look for it?**

Open Excel, Word, or PowerPoint and check the **Home** tab of the ribbon. Once the deployment of Claude for Microsoft 365 reaches you, a button labeled **Claude** appears there. You can also find the add-in under **Admin Managed** in Office's add-ins window, where its name is **Claude for Government**. Selecting the **Claude** button opens the Claude pane beside your file, and the pane shows a **Log in** button. If nothing has appeared yet, restart the Office application; deployment can take up to 24 hours. The add-in is in early access in Claude for Government.